Priya runs operations for a telehealth startup, and a developer has asked whether their web server needs any special settings before launching browser video calls. She wants to know if a missing setting will break the product or only affect speed.

The Video SDK for Web reference in the partner-built Zoom plugin (in Anthropic's knowledge-work-plugins repository) covers this under the heading SharedArrayBuffer. For optimal performance with the Zoom Video SDK for Web, it recommends sending two headers from the server:

```
Cross-Origin-Opener-Policy: same-origin
Cross-Origin-Embedder-Policy: require-corp
```

The same reference notes that as of SDK v1.11.2, SharedArrayBuffer is elective, meaning it is not strictly required. For Priya's team, on v1.11.2 or later, the two headers are a performance recommendation and not a precondition.